`POST /v1/sessions/{sid}/threads/{tid}/archive` archives a thread in a Claude Managed Agents (beta) multiagent session. A session allows at most 25 child threads (threads other than the primary one), and a child thread keeps counting toward that maximum while it is idle, until it is archived. From the Python SDK:

```python
client.beta.sessions.threads.archive(thread_id, session_id=session_id)
```

Two kinds of thread are exempt from the 25: advisor threads, which serve an advisor that the agent consults mid-turn, and the threads that belong to a dynamic workflow run.